What should a test-writing subagent do when the code under test looks wrong? In a Claude Managed Agents (beta) specialist team, it is instructed to report the problem and leave non-test code unedited. Its report also covers pass/fail, the relevant output and the paths of added files. A reviewer gets comparable limits: only the files it is pointed at, findings as file:line with interleaving and fix, and a plain statement if it found none. Such scope and format rules go in each specialist's `system` prompt. The test writer's, in Python:

```python
system="Write focused tests for the behavior you are given, run them with the command you are given, and report pass/fail, the relevant output, and the paths of files you added. Do not edit non-test code; if the code under test looks wrong, report that instead."
```